**Q: Every browser tool call in a Messages API response comes straight from the model, doesn't it? I don't see who else could be making them.**

Not necessarily. A browser tool call can be invoked by the model directly, or by a server tool acting on the model's behalf. The Claude Messages API records which one it was in the `caller` field, of type `ToolUseCaller`. That field appears on browser tool use blocks, the objects with `type: "tool_use"` and `toolset_name: "browser"` that represent one action each, such as `BrowserKeyToolUseBlock` and `BrowserHoverToolUseBlock`. The reference describes it as "Which party invoked the tool call: the model directly, or a server tool on its behalf."